**I've been told Claude's Kajabi connector has newsletter tools that are separate from its email broadcast and sequence tools. Is that so?**

Yes. The Kajabi connector's tool list in the Claude marketplace has five email and newsletter tools, and the newsletter ones are distinct entries. For broadcasts there is `create_broadcast`. Sequences have two tools, `create_sequence` and `add_sequence_email`. Newsletters have two as well, `create_newsletter` and `create_newsletter_post`. Each is a named action that Claude can call in Kajabi through the connector. The listing's description sums up the email side by saying that Claude can draft email broadcasts and sequences.